`listeners_update` is the WebSocket message type that broadcasts the active listeners in the email-agent demo (anthropics/claude-agent-sdk-demos). Listeners are event-driven TypeScript scripts, and each is described by a `ListenerConfig` with an `id`, a `name`, an optional `description`, an `enabled` flag and an `event`. In the Listeners specification the message has only two fields, the `type` and a `listeners` array of those configs:

```typescript
{
  type: "listeners_update",
  listeners: ListenerConfig[]
}
```